**Finding the ID of a message sent to a Managed Agents session**

After a user message is posted successfully to a Claude Managed Agents session, the beta Send Events endpoint answers with status 200 and reports the sent events back. In Anthropic's example, the `user.message` event keeps its `type` and `content`, has the `id` `sevt_011CZkZGPp1iBcp4kaQSihUm`, and shows `processed_at` as `2026-03-15T10:00:00Z`. These sent events are found in the response field called `data`:

```json
{"data": [{"id": "sevt_011CZkZGPp1iBcp4kaQSihUm", "content": [{"text": "Where is my order #1234?", "type": "text"}], "type": "user.message", "processed_at": "2026-03-15T10:00:00Z"}]}
```